Priya builds internal tools at a logistics firm. Her team manages its Claude Managed Agents resources as code, and she needs to store an OAuth login for an MCP server alongside everything else.

The Anthropic Terraform provider, which is in public beta, handles this with the `anthropic_beta_vault_credential` resource, a credential stored in a vault. Its `auth.mcp_oauth` block configures an OAuth credential for an MCP server. The block has five arguments, all optional: `access_token_wo`, `access_token_wo_version`, `expires_at`, `mcp_server_url` and `refresh`. Between them they cover the token, its version number, its expiry, the server's URL and the refresh token configuration. Priya starts without refresh. Setting the write-only `access_token_wo` needs Terraform 1.11 or later.

```terraform
resource "anthropic_beta_vault_credential" "example_beta_vault_credential" {
  vault_id = anthropic_beta_vault.example_beta_vault.id
  auth = {
    mcp_oauth = {
      access_token_wo         = "example_access_token"
      access_token_wo_version = 1
      expires_at              = "2030-01-01T00:00:00Z"
      mcp_server_url          = "https://example-server.modelcontextprotocol.io/sse"
    }
  }
}
```